**I'm new to Claude Code agent teams. Will all the teammates be crammed into one terminal, or can I see them side by side?**

Either one, because the experimental agent teams feature has two display modes. Teammates are the separate Claude Code instances that work under a lead session.

In in-process mode, every teammate runs inside your main terminal, and any terminal will do. In split-pane mode, each teammate has a pane of its own, so everyone's output is visible at the same time and you can switch into a pane to interact with that teammate directly.

The side-by-side view has a requirement: split panes need tmux or iTerm2. On Windows, run both Claude Code and tmux inside WSL.